Aiko's Claude Code mod reminds her to take a break after a timer runs out, and it behaves differently when the `CI` environment variable is set. She shortens the timer by hand before testing and keeps exporting variables in her shell.

The `claude-code/testing` kit, used with `claude plugin test`, exports ready-made mocks for both needs. Each takes `on`, the test function argument that registers stubs (hooks that answer in Claude Code's place).

`mock.clock(on)` answers the mod's `$.clock` and returns a mock clock that the test advances, so a test of a timer doesn't wait. `mock.env` answers `$.env.get` from the variables it is given:

```typescript
const clock = mock.clock(on)
mock.env(on, { CI: 'true' })
```

Her mod then reads `CI` from those variables, and the timer can keep its real length.